When an application built on Claude Managed Agents (beta) budgets its request volume, some of its calls fall outside the Managed Agents requests-per-minute limits. Those limits cover Agents, Sessions, Vaults and Environments. Two other sets of endpoints are governed by the standard tier-based rate limits of the Claude API, so their limits should be looked up there: the Files API and the Skills API.